**Q: What can my hook send back for the elicitation events in the TypeScript Agent SDK? There seem to be two of them, and I can't tell whether they differ.**

The two events are `Elicitation` and `ElicitationResult`, and apart from the `hookEventName` value their `hookSpecificOutput` shapes are identical in the TypeScript Agent SDK. Each takes two optional fields. `action` is one of `"accept"`, `"decline"` or `"cancel"`, and `content` is a `Record<string, unknown>`.

```typescript
return {
  hookSpecificOutput: {
    hookEventName: "Elicitation",
    action: "decline",
  },
};
```

For the other event, write `hookEventName: "ElicitationResult"` and use the same `action` and `content` fields.